Sven administers Claude Desktop for an engineering consultancy where staff have uploaded their own plugins, saved skills, and switched on optional company plugins. He wants all of it to survive the move to the Enterprise Admin Console.

Automatic import in Claude Desktop 5.11492.0 or later migrates uploaded plugins unless `userPluginUploadsEnabled` is `false`, and saved skills unless `skillCreationEnabled` is `false`. Optional organization plugins that users turned on migrate only when the organization offers them from its plugins directory, from a marketplace that its inference gateway serves, or from a marketplace at the same repository or URL as before. Sven should check both settings and add his marketplaces on the **Plugins** page before anyone signs in, because changing them later doesn't migrate items that were skipped.